`"end_turn"`, `"max_tokens"`, `"stop_sequence"` and `"refusal"` are examples of `stop_reason` values that end the client tool loop on the Claude API. The loop, in which the application runs tools and returns their outputs, continues only while `stop_reason` is `"tool_use"` and exits on any other value. At the exit, Claude has either produced a final answer or stopped for another reason that the application should handle.